**Finding MCP examples for runtimes, sessions, and the full feature set**

To see every MCP server feature in one reference server, open `todos-server` in the MCP TypeScript SDK repository, modelcontextprotocol/typescript-sdk. Running an HTTP deployment of the 2025 era that keeps sessions is covered by two examples, `standalone-get` and `sse-polling`. Serving on Hono, or on some other web-standard runtime, also has two: `hono` and `bearer-auth-web`. Every one of them sits in the repository's `examples/` directory and consists of a server and a client that can be run.